**`client_asserted` and `synthetic_marker`**

`client_asserted` and `synthetic_marker` are `provenance.type` values on Compliance API local session messages, which cover sessions that Claude Enterprise users run on their machines. `client_asserted` marks an assistant message that the client supplied as conversation history and that could not be matched to a captured response, so its authorship is not verified. `synthetic_marker` marks a record that the endpoint generated itself, such as the stand-in for the system prompt. Both kinds begin with a bracketed explanatory block flagged as truncated:

```json
{
  "type": "text",
  "text": "[system prompt content not shown]",
  "truncated": true
}
```